**Skills that travel with a repository**

A project can keep its agent skills next to its code in GitHub. From August 7, 2026, any Claude Managed Agents session that mounted such a repository found those skills by itself as the session started, and they were available to the agent for the length of that session. The location matters: discovery covers the `.claude/skills` directory at the root of the mounted repository.